The support dashboard of an online furniture shop labels every chat reply with the model name stored in the app's config. Since the shop enabled server-side fallback, the Claude API beta (header `server-side-fallback-2026-07-01`) in which another model takes over after a refusal, those labels are sometimes wrong.

The response itself carries the right answer. Its top-level `model` field names whichever model produced the returned message, so the dashboard should log that value. To flag turns where a backup ran, the developer looks through `usage.iterations`, the list of attempts, for an entry whose `type` is `fallback_message`. That entry is the signal that a fallback model ran.

An ordinary turn looks different. When the requested model answered, `content` has no `fallback` blocks (the markers of a handover between models), and `usage.iterations` contains no `fallback_message` entry.